# Choosing what your AI security server decides on

A developer building the server for Inference hooks, a Claude Enterprise feature, receives events from Anthropic and replies with allow or deny. The useful first question is which input the verdict should rest on.

**Rest it on your own rules.** This is a policy engine. Model allowlists, project-scoped restrictions and working-hours controls are typical rules, all enforced before inference starts. Pick this when the concern is which model, which project or what time.

**Rest it on a file's label.** With **Check files** on (file checks are in beta), the server can accept or refuse an uploaded file by its Microsoft Purview sensitivity labels, also called MIP labels. **Send file content** can stay off. Pick this when files already carry labels, and remember that file checks miss some uploads and some routes by which content reaches Claude.

**Rest it on nothing.** An archiving server writes each transcript to storage as it comes in and returns the same verdict each time:

```json
{"action": "allow"}
```

Pick this when you would rather have transcripts pushed to you than poll the Compliance API for them.

**Don't rest it on inputs you may not receive.** A rule such as "deny when the system prompt mentions a certain tool" can't work, since system prompts and tool definitions are never sent to the server. A rule that reads project instructions, project documents, saved preferences or selected code is unreliable, because content provided outside a message might not be inspected.